New hires on Arjun's team keep messaging him after Claude Code refuses a production release, because the refusal says only "not allowed." He wants the way forward to show up in the session.

The refusal comes from a `PreToolUse` hook, a script that runs before a tool call and returns allow, ask, or deny with a `permissionDecisionReason`. Who reads that reason depends on the decision. On an ask, it is shown to the person. On a deny, it is shown to Claude. Arjun should therefore write the deny message with both the reason and the route to approval, so Claude can pass them on:

```json
{
  "hookSpecificOutput": {
    "hookEventName": "PreToolUse",
    "permissionDecision": "deny",
    "permissionDecisionReason": "Production needs an approved change ticket. Open a change ticket at https://change.example.com/new for version 4f2c9e1, wait for the release manager to approve it, then call release again with that ticket number."
  }
}
```